Paged at 2 a.m., the on-call engineer for a freight-scheduling product wants to look at the agent's backlog and halt one runaway job from a terminal, without writing a script. His first instinct is to log in to the machine where the jobs execute.

For a Claude Managed Agents self-hosted environment, the `ant` CLI has both operations:

```
ant beta:environments:work stats
ant beta:environments:work stop
```

The first command inspects the work queue that the worker polls, and the second stops a work item. They are beta control-plane commands that use the API key rather than the environment key held by the worker.

Logging in to the worker host is the wrong move. Setting `ANTHROPIC_API_KEY` there exposes an organization-scoped credential to the agent's tool calls, so he should run the commands from his own workstation or another outside machine.